**`request_id` and support requests for the Claude Tag API**

The `request_id` value appears in the body of a Claude Tag API response, and it is the item to include whenever you contact support about a request that failed. Copy it from the response to the specific call that you are reporting. The Claude Tag API is in beta, is available only to Claude Enterprise organizations, and is called with the header `anthropic-beta: experimental-claude-tag-2026-10-21`.